**Some of our services pin a dated Haiku model and others use an alias. Does each one map to a different Claude Haiku 5.5 ID on the Claude API?**

No, they all collapse into one value, `claude-haiku-5-5`. Three old strings get that replacement:

| Old ID | Model | New ID |
|---|---|---|
| `claude-3-haiku-20240307` | Claude Haiku 3 | `claude-haiku-5-5` |
| `claude-3-5-haiku-20241022` | Claude Haiku 3.5 | `claude-haiku-5-5` |
| `claude-3-5-haiku-latest` | Claude Haiku 3.5 (alias of the dated ID) | `claude-haiku-5-5` |

Put it in the request's `model` field:

```json
{
  "model": "claude-haiku-5-5",
  "max_tokens": 16000,
  "messages": [{ "role": "user", "content": "..." }]
}
```

Amazon Bedrock is the exception to remember: there you use the Claude Haiku 5.5 ID listed for that platform.